A Claude Fable 5.1 advisor was consulted about 1.4 times per attempt when Anthropic paired it with Claude Opus 5.5 at `high` effort on an internal agentic-coding benchmark, and 4% of attempts received no advice. The pairing scored 90.1% at $2.92 USD per attempt, about 2.1 times the cost of the executor (Opus 5.5) alone. Because that point lands about on Opus 5.5's own effort curve, the advisor bought about what more effort does.